Seeing what the coding agent's subprocess outputs means filtering CloudWatch events for `agent.entrypoint`, since that output arrives via OTEL. The command is `aws logs filter-log-events` with a log group ending in the runtime ID, listed on 2026-02-26 as `/aws/bedrock-agentcore/runtimes/claude_code_reinvent-1eBYMO7kHw`. Progress also shows on GitHub: `gh run list --workflow "Agent Builder"` lists workflow runs, and `gh api` fetches the issue's comments and the commits on `agent-runtime`. CLAUDE.md in Anthropic's archived riv2025-long-horizon-coding-agent-demo gives these as its monitoring commands.